**Web search blocks came back next to the compaction block**

*Q: Our agent runs on a Claude message thread with web search. The response that hit the compaction trigger has server tool blocks beside the `compaction` block. Should I copy the whole content array into the new thread?*

Copy only the `compaction` block. When you restart a thread after threshold compaction (beta, the `compact_20260112` edit), the create request opens with an `assistant` message that contains that block and nothing else. The response's other blocks, server tool blocks included, stay out, and so does every message from before the block.

The request that reached the trigger needs no repeat either. The summary spans the entire conversation, including that request's new messages such as `tool_result` blocks. With async tools, note that the new thread can't accept later results from a call that is still running.